Whether a member has to reinstall a disabled Claude Desktop extension after an admin approves it comes down to its origin. If the member got this desktop extension (a local MCP server) from the directory, no reinstall is needed, because Claude Desktop re-enables it at its next check of the list. If the member installed it from an `.mcpb` file, they need to open the directory and install it there. Both rules apply when a Team or Enterprise admin adds the extension later to the desktop extension allowlist.